**How to get a summary from Claude that Python code can split into sections**

These steps follow the sublease example in the Claude Cookbook summarization guide. `client` is the notebook's Python API client, and `get_text` is its helper for reading the text of a reply.

**1. Ask for tagged sections and a wrapper.** Request bullets inside one XML header per section, show a brief sample, and ask for outer tags around the whole answer:

```
Provide the summary in bullet points nested within the XML header for each section. For example:
<parties involved>
- Sublessor: [Name]
// Add more details as needed
</parties involved>
Do not preamble. Wrap your entire summary in <summary></summary> tags.
```

**2. Stop at the closing wrapper tag and cut at the opening one.**

```python
response = client.messages.create(
    model="claude-sonnet-5-5",
    max_tokens=8192,
    system="You are a legal analyst specializing in real estate law, known for highly accurate and detailed summaries of sublease agreements.",
    messages=[{"role": "user", "content": prompt}],
    stop_sequences=["</summary>"],
)
sublease_summary = get_text(response).split("<summary>", 1)[-1].strip()
```

The stop sequence removes `</summary>`. The split discards `<summary>` along with anything that came before it, leaving only the tagged sections.

**3. Turn the tags into a dictionary.**

```python
import re

def parse_sections_regex(text):
    pattern = r"<(.*?)>(.*?)</\1>"
    matches = re.findall(pattern, text, re.DOTALL)
    parsed_sections = {}
    for tag, content in matches:
        items = [item.strip("- ").strip() for item in content.strip().split("\n") if item.strip()]
        parsed_sections[tag] = items
    return parsed_sections
```

The backreference `\1` pairs each opening tag with a closing tag of the same name, and `re.DOTALL` lets a match run over several lines. Every non-empty line becomes a list item with its bullet dash removed, so `parsed_sections["parties involved"]` holds the parties.

Parsing section by section is possible because each one has its own tag. XML is a choice here, and JSON or any other format could serve the same purpose.